**Q: We set `allowManagedPermissionRulesOnly` in our managed settings. Plugins that Claude Desktop mounts by path still keep their own `allowed-tools`, though, right?**

Not since Claude Code 2.1.305. That release changed plugins that Claude Desktop mounts by path so that they no longer keep their `allowed-tools` when your organization's managed settings set `allowManagedPermissionRulesOnly`.

Two conditions define the change. The plugin has to be one that Claude Desktop mounts by path, and the organization's managed settings have to set `allowManagedPermissionRulesOnly`. Since yours do, any such plugin loses its `allowed-tools` under the 2.1.305 change. What you remember is the earlier behavior, where those plugins kept them.